**A second redirect URI on the Entra app**

While preparing her food distributor's Microsoft Entra app registration so that the Claude add-in can use Office work accounts, Leila finds an entry already there and isn't sure whether to leave it:

```text
https://pivot.claude.ai/msal-redirect.html
```

Microsoft sign-in for the Claude for Microsoft 365 add-in, which connects to Foundry or a gateway when the add-in is managed from the Enterprise Admin Console, doesn't need that URI. It uses a Single-page application platform with a different one:

```text
brk-multihub://pivot.claude.ai
```

Leila should remove the `msal-redirect.html` URI, with one exception to check first. It stays if a manifest's sign-in or Bedrock's sign-in uses this app in Office on the web. If neither does, she removes it.